# Worked example: reviewing a Datadog automation script

An engineer has drafted a script that tags a host, mutes it during maintenance, posts an event, and then looks for RUM (real user monitoring) errors. A reviewer checks it against the Datadog API reference in the `datadog-api` skill from Anthropic's claude-tag-plugins repository.

**Tagging.** The draft tries to change tags at `/api/v1/tags/hosts`. That path is listed only with `GET`, which returns all tags by host. One host's tags live at `/api/v1/tags/hosts/{host}`, where `GET`, `POST`, `PUT` and `DELETE` are available, so the reviewer changes the path.

**Muting.** The call to `POST /api/v1/host/{name}/mute` has the right body shape, `{"end":<unix_s>,"message":"..."}`. The reviewer confirms that `end` is in Unix seconds and adds a closing call to `POST /api/v1/host/{name}/unmute`.

**Retrying.** The script resends the event whenever a request times out. The reference states that none of the write endpoints are idempotent, so a second post produces a second event, just as a repeated monitor creation produces a second monitor. The fix is to check whether the event exists before trying again.

**Searching.** Suppose the RUM step returns `400`. The reference's advice for that code is to see whether the JSON:API `{"data": ...}` envelope is absent or wrongly present. The draft wrapped its body in `data`, but `POST /api/v2/rum/events/search`, which searches sessions, views, actions, errors and resources, takes `{"filter":{"query","from","to"},"sort","page"}`. The reviewer removes the wrapper and keeps the query:

```
@type:error @application.id:<id> @error.source:source
```